**Code review question: which is riskier on an EFS request to Claude on Bedrock, dropping the profile ID or dropping the project ID?**

Dropping the project ID is the one to guard against, because it can fail silently. For Enterprise Frontier Safeguards (EFS) on Amazon Bedrock, each end customer has a Bedrock project linked to a user profile that identifies them to Anthropic. The two mistakes behave differently:

- If the request names the project but has no profile, or has a profile other than the linked one, it fails with a 400 error.
- If the request names no project, it can be served without EFS, and no error comes back.

Have reviewers confirm that every EFS call names both the project and its linked profile, and that it targets the `bedrock-runtime` endpoint in the project's Region.